**Counting refusals from redirects would mislead**

Imagine an app that logs every denied link as "customer said no". Some of those people never had a choice: the approval page listed no organization, the **Who can link** setting blocked everyone, or the app wasn't live and they weren't on its **Test users** list. Those outcomes look the same as a click on **Cancel** in the Claude Platform OAuth linked billing beta. Each delivers `error=access_denied` with the description `the user declined the request`.